Logs from a spreadsheet-analysis agent show that some requests to condense its history return nothing, and resending them unchanged rarely seems worth it. The developer wants to know what to alter before a second attempt.

In on-demand compaction (Claude API beta, header `compact-2026-09-04`), a response without a summary is a 200 with empty `content`, and its `stop_reason` is the one the summarization call ended with. Three values point to a specific change:

- `"tool_use"`: the model called a tool and wrote no summary. Resend with `instructions`, the custom summarization prompt, telling it not to call tools.
- `"max_tokens"`: the summary was cut off. Resend with a larger `max_tokens`. On Claude Opus 5.6, which writes long summaries, set at least 16,000.
- `"model_context_window_exceeded"`: the summarization prompt had no room. Resend with shorter `instructions` or fewer messages.

The agent may also continue without a summary and compact later.